`AnthropicClient` is the starting point of a vision program written with the Claude API C# SDK. After importing `Anthropic` and `Anthropic.Models.Messages`, the program creates the client with `new()` and awaits `client.Messages.Create`. The request names `claude-opus-5-6`, sets `MaxTokens` to 1024, and holds one `UserMessageParam` with the image blocks first and the question last.

```csharp
using System.Collections.Generic;
using Anthropic;
using Anthropic.Models.Messages;

AnthropicClient client = new();

var response = await client.Messages.Create(new MessageCreateParams
{
    Model = "claude-opus-5-6",
    MaxTokens = 1024,
    Messages =
    [
        new UserMessageParam
        {
            Content = new List<ContentBlockParam>
            {
                new ImageBlockParam { Source = new UrlImageSource { Url = "https://example.com/chart.jpg" } },
                new ImageBlockParam { Source = new UrlImageSource { Url = "https://example.com/map.jpg" } },
                new TextBlockParam { Text = "What is in these images?" },
            },
        },
    ],
});
```